Valuecase MCP, which connects Claude to a Valuecase workspace, lets users spin up personalised spaces from templates, set custom properties and filter their Spaces. Spaces here refers to the digital sales rooms and onboarding spaces kept in Valuecase. The Valuecase App listing on the Claude marketplace says that all of these actions are possible "without switching tools".